With a hackathon clock ticking, two students building a campus lost-and-found bot want to skip setup and open a conversation straight away, with nothing created beforehand.

Claude Managed Agents requires one step first. A session, the stateful interaction that produces an event stream, references a pre-created agent by ID, so the agent must exist before any session starts. The agent is a persisted, versioned object holding the model, system prompt, tools, MCP servers and skills. Every flow begins with this call:

```
POST /v1/agents
```

Next, the students create a session at `/v1/sessions`, giving it three things: the agent's ID, an environment (a template for provisioning the container where tools execute, managed at `/v1/environments`) and initial instructions. A session can override the agent's `model`, `system` or `tools` for that session only, but it still has to point to an existing agent.